Wordpress MCP is a plugin listed in the Claude marketplace. Its job is managing WordPress sites, and it does this through the WordPress MCP Adapter. The listing describes the plugin's scope as "content, admin, WooCommerce, and more", which means it reaches the material a site publishes, the administration of the site, and store management for sites that use WooCommerce.